PuTTY `.ppk` key conversion in Claude Desktop on Windows gives the OpenSSH `ssh` client a copy that it can read, but the app skips it in three cases:

* The key lacks a passphrase and its file sits on a network share, is on a different drive from the application-data directory, or is encrypted by Windows.
* `~/.ssh/config` is the only place that names the file.
* The installed version is earlier than 18.35363.0.

For any of these, export the key in OpenSSH format and have the user choose the exported file as the connection's identity file.